A reply from the Embat plugin for Claude covers only what the person asking is already able to see, according to the plugin's marketplace listing. The explanation given is that the user's existing permissions carry over to Embat's TellMe. In the listing's words, "TellMe is read-only and inherits your existing permissions."